**Q: We're on Claude Platform on AWS and want to move a telemetry destination from `include` to `exclude` with the Anthropic Terraform provider. The plan will list every workspace that gets dropped, won't it?**

A: Not necessarily. On Claude Platform on AWS, Terraform sees only the workspaces of your account and Region in an `anthropic_telemetry_destination`'s list. Other workspaces on that list are invisible to it.

An apply that switches the `workspaces` argument between `all`, `include` and `exclude` can remove those other workspaces from the list, and the plan does not show that. The same holds for an apply that replaces the destination. A clean-looking plan for your switch therefore doesn't confirm that the workspaces Terraform can't see will remain on the list.